# Briefing: What the `update` Skill Reads and What It Needs Permission For

**Subject.** The `update` skill is part of the productivity plugin in anthropics/knowledge-work-plugins, a GitHub repository from Anthropic. Its description reads, in part, "Sync tasks and refresh memory from your current activity." Tasks live in a markdown file, `TASKS.md`, and memory holds the user's people, projects and terminology.

**Intended uses.** The skill is meant for bringing new assignments from a project tracker into `TASKS.md`, for triaging tasks that are stale or overdue, for filling in memory when a person or project is unknown, and for running a comprehensive scan that catches todos buried in chat and email.

**What the comprehensive scan reads.** With `/productivity:update --comprehensive`, Claude is instructed to gather data from the MCP sources that are available. There are four kinds:

- Chat, where it searches recent messages and reads active channels.
- Email, where the search covers sent messages.
- Documents, where it lists the docs touched recently.
- Calendar, where it lists both recent and upcoming events.

**Standing rules.** The skill's notes say: "Never auto-add tasks or memories without user confirmation". Links to external sources are kept when they are available. The `--comprehensive` mode always runs interactively.

**How often to run it.** By its own description, the skill is "Safe to run frequently — only updates when there's new info".